**Q: Our emails have to look like our brand. Does Attentive's Claude plugin do anything with templates and styling?**

It does. Email design is one of the key features that the Claude marketplace listing gives for the Attentive MCP server, the component that connects an Attentive account to Claude and other AI assistants. You can create new email templates and edit templates. You can apply brand kit styles and fonts, and you can use the brand assets you already have. Listed tool names in this area include `create_email_template`, `get_email_template` and `get_email_branding_styles`. The server instructs the assistant to request your confirmation before creating or changing content, and the features available depend on your Attentive account and enabled capabilities.